**`String` versus `Pathname` in Ruby uploads**

`String` and `Pathname` mean different things to `client.files.upload`, the upload method of the Claude Files API in the Anthropic Ruby SDK. A plain `String` becomes the body of the uploaded file; the SDK does not open it as a path. A `Pathname` is what points at a file on disk:

```ruby
require "pathname"

client.files.upload(file: "report.pdf") # uploads the text "report.pdf"

client.files.upload(
  file: Anthropic::FilePart.new(Pathname("report.pdf"), content_type: "application/pdf")
) # uploads the PDF itself
```

`client.files` needs SDK 1.64.0 or later and no beta header.